A server that answers from your laptop but refuses to connect in Claude may be hidden from Anthropic by a VPN, a firewall, or a private corporate network. Your own access isn't what counts, because Claude calls the server from Anthropic's cloud. For a custom connector to work, its remote Model Context Protocol (MCP) server has to accept traffic over the public internet from Anthropic's IP ranges, unless your organization links it by way of an MCP tunnel.